An interactive-fiction app keeps long stories affordable by replacing old chapters with its own summary and resending only the latest turns to the Claude API. Its developer wonders whether the whole scheme must be rewritten now that Claude's reasoning is checked against history.

A rewrite is not required. Preserved thinking verifies that the conversation before a replayed `thinking` block is unchanged, and a summary changes it. Keep-tail compaction, which this app does, and background compaction have no append-only client-side form without the `compact-2026-09-04` beta, called on-demand compaction.

When your own code summarizes or cuts older turns, either remove the thinking from the turns you keep, or send `prefix_mismatch_behavior: "drop_block"` under `thinking.block_binding`. A planned drop after your own summary is an accepted use of that value. The developer should measure the existing scheme, choose `"error"` or `"drop_block"`, and record the decision.